`beta`, the SDK and CLI namespace that held the Claude API's telemetry destination methods during the OpenTelemetry beta, is the place to move calls out of when migrating. Upgrade the Anthropic SDK or CLI first. The upgraded versions keep the `beta` methods, but those methods no longer send the `anthropic-beta: telemetry-destinations-2026-08-11` header, so their responses contain only the new field names. In the Python SDK, a call outside `beta` looks like this:

```python
client = anthropic.Anthropic()

destination = client.organization.telemetry_destinations.create(
    endpoint_url="https://gateway.example.com/otlp",
    headers={"authorization": "Bearer YOUR_OBSERVABILITY_API_KEY"},
    traces={"content_mode": "metadata_only"},
    workspaces={"type": "all"},
)

print(destination.id)
```